A tutoring platform flags a lesson as failed by checking one field when the agent's session goes quiet. The team is about to let the agent keep talking to students while a slow grading tool runs, and it wants refusals and errors to keep reaching its alerts.

The feature is async tools in Claude Managed Agents (beta, header `managed-agents-2026-04-01`), which let the agent work and respond while tool calls run. For these sessions, reading `stop_reason` alone isn't enough to detect a model refusal or a failed turn. The client should also read `stop_details` on idle events, and it should read `session.error` events as well.

Field names differ by SDK language. Java and PHP use `stopReason` and `stopDetails`, while C# and Go use `StopReason` and `StopDetails`. If the tutoring backend is in Go, its check covers `StopReason`, `StopDetails` and the `session.error` events on the stream.